An escape room designer uses a Claude tool to check that a chain of clues can be solved in order. It sometimes approves a chain with a gap in it, even at the effort level that the developer picked for `claude-opus-5-6`.

Adaptive thinking on the Claude API lets Claude determine how much to reason, and prompt wording can ask for more when effort, the main control, hasn't been enough. There are two ways, depending on scope. If every turn involves clue chains, this system prompt line covers the whole conversation:

```text
This task involves multistep reasoning. Think carefully before responding.
```

If the designer mostly chats about themes and props and only sometimes submits a chain, the tool can end that one user message with this line, which affects that turn only:

```text
Please think hard before responding.
```